Home brewers of kombucha chat with a fermentation tracker for the full length of a brew, all in one thread on Claude Sonnet 5.5. The migration to Claude Sonnet 5.6 includes a reworded system prompt and an adjusted tool definition, and the developer intends to apply both everywhere at once.

Open threads are the problem. Claude Sonnet 5.6's prefix check, which by default returns a 400 error if the system prompt, tools or messages before a returned thinking block have changed, also covers thinking blocks from Claude Sonnet 5.5 and Claude Haiku 5.5. Those migration changes belong in new conversations.

A running conversation that needs an edit, or already has one, has two paths. It can finish on the current model, or its failing blocks can be dropped with `prefix_mismatch_behavior: "drop_block"` and the `thinking-binding-controls-2026-08-01` beta header, a stopgap that can raise output tokens.